**Q: In my Python Agent SDK app, users can cancel a turn. Can I tell from the final message that it was cut short?**

Yes, check `terminal_reason` on the `ResultMessage`. It says why the query loop ended, with values such as `"completed"`, `"max_turns"`, `"api_error"`, `"aborted_streaming"` or `"aborted_tools"`. Either aborted value means the turn stopped before completing, commonly because of `interrupt()` or a permission callback returning `PermissionResultDeny` with `interrupt=True`.

Handle `None` too. The field is `None` on CLI versions that predate it, on results from local commands such as `/voice` or `/usage` (they bypass the query loop), and on synthesized error results emitted when the session fails fatally.

```python
def was_aborted(message):  # message is a ResultMessage
    return message.terminal_reason in ("aborted_streaming", "aborted_tools")
```